The 400 that Claude Sonnet 5.5 returns for `thinking: {type: "disabled"}` carries its own fix. It opens with `To turn thinking off on this model, send "thinking": {"type": "between_tools"} instead of {"type": "disabled"}.` There are two ways to respond: keep thinking enabled and reduce effort, or follow the message. Under the second, Claude Sonnet 5.5 answers without thinking first, yet its brief notes between tool calls come back from the Claude API as thinking blocks. That behavior belongs to the `between_tools` type.